An elevator-maintenance firm tracks a security control that was signed off as failed with an end date, and its developer wants one notification at the right moment instead of daily noise.

In the Compliance API's daily Security posture check, this is a newest stored `attested`, `changed`, or `renewed` activity as Failed (`control_failed`). The verdict is Expected, with nothing to compare, when the response's `attestation` is `null` and `status` is one of three things:

- `failed`;
- any status that the automatic check gives;
- `not_attested`, but only from the end date on.

The end date is `review_date`, read in UTC, so the job should not compare it in local time. The single action comes when `status` leaves `failed` from the end date on: act once at that point.